Sam blocked a retired vendor's domain for Claude across all of his company's Slack, yet requests to it still go through from `#procurement`.

In Claude Tag, a domain block at a wider scope, such as **Slack** (every connected workspace and channel), gives way to an allow at a narrower scope, such as a channel. The allow can be a domain entry or a connector. Agent Proxy, which blocks or forwards the requests it receives, then forwards the requests that the narrower scope allows.

To keep the domain blocked across Slack, Sam checks that no workspace or channel allows it. Two indirect allows also count: a `*` domain entry at that workspace or channel, and a connector whose allowed websites include the domain. He starts with the `#procurement` page and its workspace's page on the **Channels** tab at `claude.ai/admin-settings/claude-tag`.